The `anthropics/claude-tag-wif-gateway-sample` gateway acts as a proxy to mapped downstream services, handling requests on this route in `gateway/main.py`:

```
/services/{name}/{path}
```

When it forwards a request, the gateway injects a downstream credential that it takes from an environment variable. The Claude Tag identity token that arrived with the request is never forwarded downstream.